Three developers wrote different tools for the same Model Context Protocol (MCP) server at a design agency, and each chose a different way to report missing permissions. Sofia, the platform lead, hears that connected apps behave unpredictably and that designers keep getting asked to approve access.

Two recommendations in the MCP authorization specification (version 2026-07-28, for HTTP-based transports) apply. They concern the insufficient-scope response, the `403 Forbidden` reply whose `WWW-Authenticate` header lists needed permissions in its `scope` parameter.

First, servers SHOULD be consistent in their scope inclusion strategy, the rule for deciding which scopes go into that parameter, so that clients get predictable behavior. Second, servers SHOULD weigh the impact on user experience when choosing which scopes to include, because misconfigured scopes may require frequent user interaction.

Sofia has the team settle on one strategy for all tools and review the scope lists behind the repeated prompts.